An embedded systems engineer drafts long prompts in a modal editor and pastes them into Claude Code, because he misses moving around text with motions. He has also customized several Ctrl shortcuts and does not want to lose them.

Vim mode in Claude Code removes the need for the paste routine. He enables it with the Editor mode setting in `/config`. Vim mode and keybindings operate independently, each at its own level. Vim mode works at the text input level, where it handles cursor movement, modes and motions. Keybindings, configured in `~/.claude/keybindings.json`, work at the component level, where they handle actions such as toggling todos or submitting a message.

Most Ctrl+key shortcuts pass through vim mode to the keybinding system, so most of his custom combinations keep working. The vim keys themselves cannot be remapped through the keybindings file.